How many records were left out, what percentage of the data they made up, which cutoff was used, what they stand for, and that they were studied on their own: these details make up the sample outlier report in the statistical-analysis skill of the Data Analyst plugin (anthropics/knowledge-work-plugins). In that illustration, 47 records (0.3%) with transaction amounts above $50K were excluded as bulk enterprise orders and analyzed separately. The skill's instruction to Claude is "Report what you did."